Farida writes the onboarding notes for a comic-book shop's inventory scripts, which call Claude through Anthropic's `ant` CLI. A colleague sent her a new install command with an extra `v2` in the middle, and she suspects a typo or some unofficial fork.

It is neither. Go has a rule that a module at major version 2 or later must have a path ending in that version. When the `ant` CLI reached 2.0.0, the release for Claude API version `2026-10-21`, its module path therefore became `github.com/anthropics/anthropic-cli/v2`. The correct command is:

```bash
go install 'github.com/anthropics/anthropic-cli/v2/cmd/ant@latest'
```

If Farida "corrected" it by deleting `/v2`, readers would receive the latest v1 release, and no error or warning would tell them so. Her Homebrew and release-download instructions can stay as written.